Shutting down a compromised MCP tunnel in Claude Enterprise leaves questions open about what happened and which credentials need replacing. Unrecognized activity is searched for in two places, the saved tunnel logs and the logs of your MCP servers. Every server behind the tunnel, authorization servers included, gets the OAuth tokens and secrets that it issued rotated. Ahead of both, your Anthropic account team hears about the incident and any failed revoke. Together these form the notify-and-investigate steps.